**Q: One of my products sold nothing for a stretch because the shelf was empty. My understanding is that the inventory-planner skill won't read that as customers losing interest. Correct?**

A: Correct. The inventory-planner skill in Anthropic's Small Business plugin states that "A period of zero sales because there was no stock is not zero demand," and warns that treating it as zero demand is how an item gets under-ordered forever. A stockout period, when the item could not sell, is one of the one-off distortions the skill tells Claude to exclude from the sales baseline wherever they can be identified. A single wholesale order and a returned batch are the other examples it gives.